Picture two engineering groups adopting Claude Managed Agents. The first wants the agent's tool calls to execute on machines it operates and is content for Claude to stay on Anthropic's side. Its match is the feature called self-hosted sandboxes. The second group intends to host much more: the sandboxes, but also the API, the agent loop and the storage. Since those four pieces make up the complete service, this group needs the option named Self-hosted Claude Managed Agents. Sandboxes run on the developer's infrastructure in both cases, and the difference is who hosts everything else.